**We're prototyping screens for a fintech app, and a teammate says the stock design taste of Claude Opus 4.8 works for any kind of product. True?**

Your teammate is overstating it. Claude Opus 4.8 has strong design instincts, but its default (warm cream backgrounds near `#F4F1EA`, serif display type, italic word-accents, a terracotta or amber accent) suits particular briefs. Editorial, hospitality, and portfolio work read well in it. Fintech is among the poor fits, along with dashboards, dev tools, healthcare, and enterprise apps.

For your screens, override the default in one of two reliable ways. Either specify a concrete alternative design in the prompt, or have Claude Opus 4.8 propose several visual directions before it builds anything.